# Troubleshooting parallel tool calls in the Messages API

**Background.** In parallel tool use, one Claude response contains several `tool_use` blocks (requests to run a tool), each with a separate `id`, and its `stop_reason` is `tool_use`. Your code answers each with a `tool_result` block. Both problems below come from how those answers are sent. The Python examples use `resp` for the response and `results` for the list of `tool_result` blocks.

## Symptom: the API rejects the request after a tool turn

**Likely cause:** the loop was written for a single tool call. It reads the first `tool_use` block, returns one result and leaves the remaining calls unanswered.

**Check:** count the `tool_use` blocks in the last response and the `tool_result` blocks in your reply. A response with ids `toolu_01`, `toolu_02` and `toolu_03` needs three results.

**Fix:** run every call and return one result for each.

## Symptom: Claude makes fewer parallel tool calls than expected

**Likely cause:** each result travels in a user message of its own. The conversation history then reads as though Claude had requested one tool at a time, which is a common reason for reduced parallel calling. This guidance comes from a Claude Academy lesson whose demo ran on Claude Sonnet 5 (`claude-sonnet-5`) in September 2026; results may differ on newer models.

**Check:** look for this shape in the loop.

```python
for r in results:
    messages.append({"role": "user", "content": [r]})
```

**Fix:** append the assistant turn, then a single user message that holds all the results.

```python
messages.append({"role": "assistant", "content": resp.content})
messages.append({"role": "user", "content": results})
```

Grouping the results this way keeps Claude calling tools in parallel.